**I've got signups per visitor for two landing page variants, just raw counts. Is that the kind of thing the skill in "What If the Odds-Maker Built This" is meant for?**

Yes, that case matches the skill's description closely. The "What If the Odds-Maker Built This" plugin, made by Lex from SigmaStudioz and listed in the Claude marketplace, includes one skill, named `what-if-the-odds-maker-built-this`. Its description says to load it for decisions based on a comparison of two sampled groups, and it explicitly includes raw counts.

The description gives three examples of such counts: purchases per visit, signups per visitor and failures per attempt. Signups per visitor is one of those three, and two page variants each measured on a sample of visitors are two sampled groups.